**Choosing how Claude gets source material: fetched pages, search results, or citable documents**

An application that grounds Claude's answers in outside material can draw on three Claude API features that arrived between July and September 2025. The right one depends on where the material lives.

*The material is at a known web address.* The web fetch tool retrieves the full content of specified webpages and PDF documents. It launched in beta on September 10, 2025. It suits a request such as "summarize the report at this link," where the target is already named.

*The material is in your own knowledge base.* Retrieval-augmented generation (RAG) means looking up relevant passages and handing them to the model. For this design, use search result content blocks. Your tool returns search results that carry source attribution, and Claude cites those sources automatically, with citation quality that matches web search. Custom knowledge base applications no longer need document workarounds to get citations.

*The material is a document that your tool produces.* Client-side tool results, the outputs that your application sends back after running a tool, have supported citable documents since September 3, 2025.

Check the beta status of search result content blocks before copying an older example. When the feature first shipped on July 3, 2025, requests needed the beta header `search-results-2025-06-09`. On August 8, 2025, the blocks came out of beta on the Claude API and Vertex AI, and the header stopped being required on those two platforms.